In a Compliance API Security posture response, `attested_by` describes the person who attested to a control by `user_id` only; the object has no name and no email address. That ID equals the `user_id` of the `actor` on the attestation activity. To turn it into a name and email address, call List organization users, which gives those details for each current member of the organization.